# Troubleshooting: a pinned model looks wrong or lacks features in Claude Code

These entries apply when a model is pinned on a third-party provider through a variable such as `ANTHROPIC_DEFAULT_OPUS_MODEL`.

**The `/model` picker shows a raw ID instead of a model name.**
Claude Code shows a name only when it recognizes the pinned ID, meaning the exact ID of a model it knows in Anthropic API, provider, or gateway form, with or without `[1m]`. A pin of `us.anthropic.claude-sonnet-4-5-20250929-v1:0` reads `Sonnet 4.5`, with the pinned ID in the default description. An application inference profile ARN or an unknown model version shows as the raw ID, unless a `modelOverrides` entry maps a model to that ID. You can also set the label directly with `ANTHROPIC_DEFAULT_OPUS_MODEL_NAME`.

**A `modelOverrides` entry didn't change the row on Microsoft Foundry.**
That is expected. Foundry deployment names are user-defined, so Claude Code never recognizes a pinned ID there, mapped or not, and the row defaults to the deployment name.

**The description begins `Custom Opus model`.**
That is the default text. Replace it with `ANTHROPIC_DEFAULT_OPUS_MODEL_DESCRIPTION`.

**Effort levels or extended thinking are disabled.**
Claude Code turns these on by comparing the model ID with known patterns, and Bedrock ARNs or custom deployment names often don't fit. Declare the features as a comma-separated list in `ANTHROPIC_DEFAULT_OPUS_MODEL_SUPPORTED_CAPABILITIES`. Once it is set, listed capabilities are enabled and unlisted ones are disabled. Unset, built-in detection from the ID applies.

**Where these variables work.**
All three suffixes (`_NAME`, `_DESCRIPTION`, `_SUPPORTED_CAPABILITIES`) also attach to `ANTHROPIC_DEFAULT_SONNET_MODEL`, `ANTHROPIC_DEFAULT_HAIKU_MODEL`, `ANTHROPIC_DEFAULT_FABLE_MODEL`, and `ANTHROPIC_CUSTOM_MODEL_OPTION`. They take effect on third-party providers such as Amazon Bedrock, Google Cloud's Agent Platform, and Microsoft Foundry. `_NAME` and `_DESCRIPTION` also work when `ANTHROPIC_BASE_URL` points to an LLM gateway.